To raise test coverage, a mobile-app studio built a coordinator that launches hundreds of small worker agents, each writing unit tests for one function. The workers must be quick and still write sound code, and the team worries that a light setting will hurt quality.

Such workers are subagents, and intelligent, fast subagents are an example of the high-volume workload that suits Claude Fable 5.2 at `low` effort. Effort is the level that sets how much the model thinks and how many tokens it uses. On coding evaluations, Claude Fable 5.2 at `low` performs better than past models did at `low`. In Anthropic's testing, it scored close to what Claude Fable 5.1 achieved at higher effort.

Set `effort` to `low` for the workers and check the output against the studio's evals. Because early stopping is more likely at lower levels, add system prompt text about finishing the whole task.